**`claude plugin validate`: the `Runs` list and registered names**

`claude plugin validate` gained two kinds of output in Claude Code 2.1.333 (November 30, 2026). A `Runs` list began showing the commands and servers that a plugin's or marketplace's own files name. The JSON form began reporting the names registered by a mod (plugin code that extends Claude Code through `$` calls), with a mark on calls that may register other names.

```
claude plugin validate --json
```